**Two health readings that seem to disagree**

The on-call developer at a farm-equipment dealer checks claude.ai twice. At noon the failure rate is high with no trip shown. At one o'clock everything reads zero, although staff still report trouble.

Both readings are possible on the endpoint health panel for Inference hooks, the Claude Enterprise feature that gets allow or deny verdicts from an organization's AI security server.

**Failures per minute** includes every failure. Network and DNS errors are counted there but never trip the circuit breaker, which stops enforcement after sustained failures attributable to the server. The number can therefore be high while **Circuit breaker tripped** remains empty.

The zeros prove little. The panel is best-effort: when Anthropic can't read the counters, it displays zero failures and no errors, with no error message of its own. She should check the server directly before closing the incident.